**Closing the Claude Code JetBrains plugin's port to the local network on Windows**

On Windows, the Claude Code JetBrains plugin's local MCP server is reachable from the local network by default, and a connection made over the network carries the auth token and session traffic unencrypted. Unless loopback doesn't work for you, close this exposure and restart the IDE. WSL2 with default NAT networking is such an exception, so move to mirrored networking first, which needs Windows 11 22H2 or later. The switch to disable is **Accept connections from all network interfaces**, under **Settings → Tools → Claude Code [Beta] → Networking (Advanced)**.